A backend developer starting his on-call week wants to know what happened before he arrived, but he dislikes daily summaries that say nothing. Anthropic's On-Call Kit splits this into two reports in its `ONCALL.md` policy template.

The first is the weekly handoff. The team chooses its cadence and the channel it is posted to; the template's example cadence is Mondays 8am ET. The second is the morning sitrep, a situation report that is off by default. A team can switch it on for weekdays at a time it picks, with 8:30am as the placeholder. The sitrep reads `paging-log.md`, `lessons.md` and the open incident records. It "posts nothing when there is genuinely nothing", so after a night with nothing to report the developer sees no post in the channel.